Five minutes of silence ends a stream in the Anthropic C# SDK: by default, a Claude API stream that has already started fails when no data arrives for that long. An application can choose a different limit, or have none at all by using the value `Timeout.InfiniteTimeSpan`. The setting that holds the value is `StreamIdleTimeout`, available both on the `AnthropicClient` and inside a `WithOptions` call.